**Can my company pay for the Claude API by invoice, or is it card only? And is the amount fixed each month?**

Both payment routes exist: Claude API usage can be paid by credit card or through invoicing. Standard accounts accept major credit cards, and enterprise customers can arrange invoicing and other payment methods. Either way, the payment currency is USD.

The amount is not fixed. Billing follows your actual usage for the month, so a quiet month costs less than a busy one. To see how much you have consumed, use the usage tracking in the Claude Console, where the Billing page also lets you manage payment methods.